For `claude-opus-5-6` to answer "What's my name?" after being told "My name is Alice.", the earlier exchange must travel with the later request, since the Claude API is stateless unless a message thread is used. In Python, hold the history in a list, add each user turn before the call and each assistant reply after it, and pass that list as the `messages` parameter of the Anthropic SDK's `client.messages.create`.

```python
import anthropic

client = anthropic.Anthropic()
messages = []

for user_message in ["My name is Alice.", "What's my name?"]:
    messages.append({"role": "user", "content": user_message})
    response = client.messages.create(
        model="claude-opus-5-6",
        max_tokens=16000,
        system="You are a helpful assistant.",
        messages=messages,
    )
    assistant_message = next(
        (b.text for b in response.content if b.type == "text"), ""
    )
    messages.append({"role": "assistant", "content": assistant_message})
```